To change one Slack channel's entry in his company's Claude organization, Kwame's Go script currently deletes the entry and creates it again. To inspect an entry, the script lists everything and searches through the results.

The Anthropic Go SDK has direct calls for both tasks in the beta `client.Beta.Organization.ClaudeTag.SlackChannels` service. `Get` and `Update` each take a context, a string `id` and a params struct:

```go
channels := client.Beta.Organization.ClaudeTag.SlackChannels
before, err := channels.Get(ctx, id, anthropic.BetaOrganizationClaudeTagSlackChannelGetParams{})

var params anthropic.BetaOrganizationClaudeTagSlackChannelUpdateParams
// fill params before calling
after, err := channels.Update(ctx, id, params)
```

`Get` issues GET /v1/organizations/claude_tag/slack_channels/{id}, and `Update` issues POST to that same path. Because both return `*anthropic.BetaClaudeTagSlackChannel`, Kwame can log `before` and `after` with a single formatting function and drop the delete-and-recreate step.